Reacting to a new task and reporting a new worktree over HTTP both gained hook support in Claude Code 2.1.84. For worktrees, the created path is returned through `hookSpecificOutput.worktreePath` in the response JSON, using the `type: "http"` support added to the `WorktreeCreate` hook. For tasks, creating one via `TaskCreate` fires the hook named `TaskCreated`.